Kenji designs mobile apps and wants a review agent to see a reference mockup at the start of every session. Some of his mockups are hosted online, some were uploaded earlier, and some exist only on his laptop.

The Claude API's beta Managed Agents handle all three. In Create Deployment (`POST /v1/deployments`), a `user.message` event in `initial_events` can hold an `image` block, and the block's `source` has three possible types. Type `url` takes the `url` to fetch. Type `file` takes the `file_id` of a previously uploaded file. Type `base64` takes the encoded `data` plus a `media_type` such as "image/png", "image/jpeg", "image/gif" or "image/webp".

```json
{"type": "image", "source": {"type": "url", "url": "https://example.com/mockup.png"}}
```

For a laptop-only mockup, Kenji encodes it and sends:

```json
{"type": "image", "source": {"type": "base64", "media_type": "image/png", "data": "BASE64_DATA"}}
```